# Four mistaken beliefs about Claude task budgets, corrected

A task budget is a beta Claude Platform feature that tells the model how many tokens it has for a full agentic loop. It needs the `task-budgets-2026-03-13` beta header.

**"The API ends the run when the budget hits zero."** It does not. The value in `output_config.task_budget` is advisory: Claude sees a countdown and is meant to wrap up gracefully, but the Messages API never halts it for reaching the total. A hard ceiling on generated tokens comes from `max_tokens`, one request at a time.

**"I can set one on my Managed Agents session."** Claude Managed Agents has no task budgets. The Messages API is the API that offers them, and spend in Managed Agents is capped with session budgets.

**"Microsoft Foundry has one list of supported models."** It has two, split by hosting. Foundry hosted on Anthropic lists 14 models, among them the Fable and Mythos 5.2, 5.1 and 5 models, Claude Opus 5.6 and Claude Opus 4.7. Foundry hosted on Azure lists six: Claude Opus 5.5, Claude Opus 5, Claude Opus 4.8, Claude Sonnet 5.6, Claude Sonnet 5.5 and Claude Haiku 5.5.

**"Any Sonnet or Haiku model will do."** Only two Sonnet models, Claude Sonnet 5.6 and Claude Sonnet 5.5, and one Haiku model, Claude Haiku 5.5, are listed for task budgets. The Opus family has more entries: the Claude API lists Claude Opus 5.6, Claude Opus 5.5, Claude Opus 5, Claude Opus 4.8 and Claude Opus 4.7.